Typing the same terminal command by hand after every merge has worn thin for a developer at a museum audio-guide company. She also does much of her editing in Claude Code and wonders whether she must leave it to manage her agents.

The `ant` CLI for the Claude API covers both cases. Beyond interactive use, it runs in scripts and automation, and it can be used from Claude Code.

Unattended runs need a flag. `ant apply` (CLI 1.30.0 or later), which creates and updates resources such as agents from files, normally waits for approval. With no terminal, it prints the plan and stops. A script therefore runs one of these:

```bash
ant apply --yes .      # apply without confirmation
ant apply --dry-run .  # print the plan, change nothing
```

The `.` matters, because a bare `ant apply --yes` skips newly added files. `--dry-run` exits 0 even when the plan is blocked.